**Q: I've saved a few hundred resumption tokens from paused `claude-opus-4-8` turns. Can I finish them all overnight in a Google Cloud batch prediction job?**

No. On Claude Models on Google Cloud (Google managed), batch prediction jobs are closed to Resumable Messages (beta) tokens in both directions. A request inside such a job can't send a resumption token, which rules out continuing your paused turns there. It doesn't receive one either, so a request that starts in the job never gets a token for later.

Send the resuming requests outside a batch prediction job, with the beta header `resumption-2026-10-08`, from the Google Cloud project that received the tokens. Watch the clock on that backlog, because each token expires 24 hours after the response that returned it.